Navigating to an address that serves a file can set off a download that Claude should learn about. An application running the browser use tool (`browser_toolset_20260801`) on the Claude API does not have to compose a sentence about it. It attaches structured data to the result of the call that was running when the event occurred, and the API writes a line of text from that data for Claude to read. The same holds when a click is the trigger. The place for this data is an entry in `state_changes`, the side-effect array inside the result's `browser_state` content block.